**One of our scripts has broad Compliance API access. Could a bug in it overwrite something in Anthropic's Access Transparency log?**

It can't, because the API has no write path. The transparency log (in beta), an append-only signed record of your organization's Access Transparency events, is exposed through exactly six read-only Compliance API endpoints, and each is a `GET`. They share the base URL `https://api.anthropic.com/v1/compliance/transparency_log/`:

```text
GET /checkpoint
GET /keys
GET /inclusion
GET /consistency
GET /tile/{level}/{index}
GET /tile/entries/{index}
```

None of these routes deletes an entry and none amends one, so neither your script nor anyone else in your organization can change the log through the API. Because this is a beta, endpoints and response shapes can still change.